The support-desk example run in Anthropic's single-agent-loop-kit repository, carried out on 2026-10-08, did not follow the default worklist order. The person running the audit asked for the returns fold, which moves the `returns` subagent into the main agent, to go first as variant `v1`. The plan records this in a note saying that the order is "the person's, not the default", and that the default would put the orders+shipping merge first.